Before every localization check, someone at a board game app's studio types out a list of translation files for the parallel agents to inspect. The list goes stale whenever a language or expansion is added.

The approach suggested in Anthropic's orchestration mode example for the Claude API removes the hand-kept list. Its custom `Workflow` tool runs subtasks as parallel agents, and the tool's description, in Python, recommends a hybrid as a useful default:

```python
"A useful default "
"is hybrid: scout inline first to discover the work-list, then fan out over it.\n\n"
```

Scouting inline means the main agent first explores the task itself, in its own loop, to learn what pieces of work exist. Those pieces then become the strings in the tool's `subtasks` array. For the studio, the scouting step finds the current translation files and the fan-out reviews them. Since fan-out multiplies token usage, the studio should keep it for checks that justify the spend.